**Questions and answers on context cost in Claude Code**

*Why are hooks cheap in context?*
A hook is a handler that fires on a lifecycle event, and its configuration lives outside the main context window. For command, http and mcp_tool hooks, the harness runs the handler. For prompt and agent hooks, the harness makes model calls in separate windows.

*How can a large multi-agent job avoid filling the window?*
Dynamic workflows keep the orchestration plan and the intermediate results in script variables, not in Claude's context window. Anthropic says this enables scale without losing instructional fidelity. A dynamic workflow can orchestrate tens to hundreds of background agents, and the user need not specify each detail of the subagent architecture.

*How deep can delegation go?*
Subagents, the isolated assistants that handle side tasks, can nest up to five levels.

*What does the `append-system-prompt` flag cost?*
It increases input tokens. Prompt caching reduces that cost once the first request in a session has been made. Output tokens also rise if the appended text asks Claude for a more verbose or longer style.

*Does that flag change anything beyond the current run?*
No. It is passed at invocation time and applies to that invocation alone. It adds to the original system prompt and leaves Claude's role as it was.

*What are repeating workflows built from?*
Anthropic's article "Steering Claude Code" (June 18, 2026) described skills and hooks as the building blocks of agent loops. It defined those loops as repeating workflows that run until a stop condition is met. Skills are folders of instructions, scripts and resources whose full body loads only when invoked.